**Decision Guide: Choosing an Event, Type and Timeout for a Claude Code Hook**

The plugin-dev plugin's hook-development skill (anthropics/claude-plugins-official) gives guidance for each choice that goes into a hook, a script that Claude Code runs in response to an event.

**Which event fits the goal?**

- To validate or modify a tool call, use PreToolUse, which fires before the tool.
- To give feedback or log after a tool runs, use PostToolUse.
- To add context to user input or validate it, use UserPromptSubmit.
- To check completeness as the agent stops, use Stop.
- To validate a task when a subagent is done, use SubagentStop.
- To load context as a session begins, use SessionStart.
- To clean up or log as a session ends, use SessionEnd.
- To preserve context before compaction, use PreCompact.
- To log or react when the user is notified, use Notification.

**Which type?** A quick deterministic check calls for a command hook, which runs bash. Complex reasoning calls for a prompt hook, which relies on LLM-driven decisions. The skill's other two optimization tips are to cache validation results in temp files and to minimize I/O in hot paths.

**Which timeout?** Prompt hooks get 30 seconds by default and command hooks get 60. A hook that needs another limit declares it:

```json
{
  "type": "command",
  "command": "bash script.sh",
  "timeout": 10
}
```

**Which reference file?** The skill includes `references/patterns.md` for common hook patterns (8+ of them), `references/migration.md` for moving from basic to advanced hooks, and `references/advanced.md` for advanced use cases and techniques.